**Where do memory store files end up in a self-hosted sandbox?**

*New to this. I attached a memory store called "User Preferences" to a Managed Agents session that runs on our own infrastructure. Where should I look for it?*

Look in `/mnt/memory/user-preferences/`. In Claude Managed Agents (beta), the worker is the process you run to claim work items for a self-hosted environment. When it claims one whose session has memory stores attached, it downloads each store to that store's `mount_path`. Java and PHP spell the field `mountPath`, while C# and Go use `MountPath`.

That directory sits under `/mnt/memory/` and is the same one a cloud session would use. The agent learns about it from the session's system prompt, which describes the directory.